Each adjustment to a file-based sync of Claude API resources has a matching flag on the `ant` CLI's `ant apply`. Previewing without applying is `--dry-run`, and skipping the confirmation is `--yes`. Overriding changes made outside the files takes `--force`, while removing resources that no file declares takes `--prune`. Re-resolving GitHub-URL skills is `--upgrade`, and choosing a lockfile is `--lock-file <path>`. Seeing unchanged resources and complete field values in the plan calls for `--verbose` or `-v`, which alters the display and nothing else.